**Architecture curiosity:** why did the Anthropic Java SDK get divided into three artifacts when one jar would do? And does the async client get the same treatment as the sync one?

The division exists so that you can replace the default HTTP client without pulling in dependencies you don't need. `anthropic-java-core` has no OkHttp dependency and exposes `AnthropicClient`, `AnthropicClientAsync` and their implementation classes. Every one of those can work with any HTTP client, so the sync and async sides are equally flexible.

The OkHttp-specific classes are kept apart in `anthropic-java-client-okhttp`, and `anthropic-java` depends on both artifacts and exposes their APIs. A project bringing its own HTTP client depends on `anthropic-java-core` in place of `anthropic-java`.